Which inference geographies a workspace permits, and which one it uses by default, are workspace-level decisions rather than settings on an individual Claude Managed Agents agent. The permitted set is `allowed_inference_geos`, whose value is a list of geos or the literal string `"unrestricted"`. The fallback is `default_inference_geo`. Both live on the Admin API inside the workspace's `data_residency` block, and agents using the beta `inference_geo` field are validated against that policy.